An online furniture store can't take orders because its connection to a shipping service keeps failing. Devon, on the support desk of the store's ecommerce platform, has run out of things to try and needs to decide who gets the case next.

The `/draft-response` skill, part of the customer-support plugin in Anthropic's knowledge-work-plugins repository, separates escalations to a manager from escalations to product or engineering. It says to escalate to product or engineering in four situations: when a bug is critical and blocking the customer's business, when a feature gap is causing a competitive loss, when the customer has unique technical requirements beyond standard support, and when integration issues require engineering investigation.

Devon's case is an integration issue that requires engineering investigation, and it is blocking the customer's business, so it goes to product or engineering.